**Finding the repository root when code runs in a subdirectory**

A Python script or notebook may run from a folder inside a repository, in which case `os.getcwd()` returns that subdirectory and not the top level. This matters when a Claude Agent SDK agent uses the Git MCP (Model Context Protocol) server, `mcp_server_git`, which must be given a valid Git repo path. The Claude Cookbook's observability agent example solves it by running `git rev-parse --show-toplevel` with `subprocess.run`, where `git_executable` is the result of `shutil.which("git")`:

```python
git_executable = shutil.which("git")
git_repo_root = subprocess.run(
    [git_executable, "rev-parse", "--show-toplevel"],
    capture_output=True, text=True, check=True,
).stdout.strip()
```